**Q: I'm used to Claude Code pulling skills in only when they're needed. If I list several skills on a custom subagent, do they load lazily in the same way?**

No, the timing is different. On-demand loading is how skills behave in the main conversation. Skills named in a custom subagent's `skills` field are preloaded, which means they are loaded in full when the subagent starts. A reviewer subagent with `skills: accessibility-audit, performance-check` therefore has both skills loaded whenever you delegate to it and applies them to every review. Order matters during setup: first make sure the skills exist in your `.claude/skills` directory, then create the subagent or add the field to an existing agent file.